**I'm new to this. If I ask Claude to make me a spreadsheet, where does the file actually show up?**

It appears alongside the conversation. In the new Claude experience, which combines Claude Cowork and chat in one place, the files Claude creates are shown next to the conversation where you asked for them. Claude can make documents, spreadsheets with working formulas, and presentations that open in PowerPoint. You can download them to use elsewhere or ask Claude to keep refining them.

The new experience is rolling out in stages on Pro, Max, and Ultra plans on web, desktop, and mobile. On Team and Enterprise plans, it's available where Chat and Cowork unified is turned on.